A pottery-supply wholesaler wants an agent that tidies its product catalog. At first the job is only rewriting a few text files, and the developer would rather not maintain a server for that. Later she may want the same commands executed on the company's own machines.

Claude Managed Agents covers both stages, because a session's tool calls can run in either of two kinds of sandbox. Cloud sandboxes are isolated Linux containers on infrastructure that Anthropic manages, and a session's tools and code run inside them. They suit the first stage. Self-hosted sandboxes live on your own infrastructure and suit the second.

Moving to a self-hosted sandbox relocates one thing: the execution of the agent's tool calls. Claude itself continues to run on Anthropic's side.